On a newly issued work laptop, a backend developer wants Claude Code to hold a very large codebase in view at once. Claude Code responds with this message:

```
1M context is turned off
```

He assumes that his network is at fault and starts testing his connection. The message has its own specific tie: it belongs to the `CLAUDE_CODE_DISABLE_1M_CONTEXT` variable. "1M context" refers to the 1M-token context window, the amount of material that a model can consider in one conversation, and this variable is the Claude Code control connected with turning it off. The developer should check `CLAUDE_CODE_DISABLE_1M_CONTEXT` in the setup that Claude Code runs under, using that exact spelling. The same message can appear in the Claude Code CLI, the Desktop app and cloud sessions.